**Why does everyone recommend "simple compaction" for client-side shrinking on Claude Sonnet 5.5? What makes it safe?**

It leaves the check nothing to reject. Preserved thinking means the Claude API verifies each replayed `thinking` block against the history before it. In simple compaction you summarize the conversation into one plain user message, then begin the next request with that summary and the new user turn. Older turns and older thinking aren't sent, so no block exists that could fail.

The summary doesn't have to cover everything. Summarizing just the last N turns and discarding the rest is still simple compaction, provided nothing older than the summary is replayed verbatim. Wait for any open tool call to get its result before compacting. Server-side compaction or context editing remains the first choice where it fits.